**Q: I run scheduled tasks and a self-hosted environment with Claude Code on the web. What did 2.1.323 add for me?**

Claude Code 2.1.323 added three things to Claude Code on the web that touch your setup:

- **No repository option.** The repository picker for new sessions on a self-hosted environment now includes a No repository choice.
- **Delete warning.** A cloud session's Delete dialog warns you when deleting the session will pause scheduled tasks that run in it.
- **Failure notification.** You're notified when a scheduled task's run can't start because its settings require a sandbox that isn't available where the task runs.